**Decision guide: does the Amplitude plugin cover this task?**

Amplitude is one of the plugins offered in the Claude plugin marketplace on claude.com. According to its listing, it is meant for using Amplitude at the level of an expert analyst. The questions below match a task to the areas that the listing names.

*Does Amplitude still need to be set up to collect a product's data?* That work is called instrumentation, and it comes first in the listing, as "instrument Amplitude".

*Is there a chart to interpret?* Chart analysis is within the plugin's described scope.

*Does the team need a new dashboard?* The listing includes creating dashboards, and names it separately from analyzing charts.

*Is the task about an experiment?* Managing experiments is one of the named areas.

*Is the question about who uses the product?* The listing covers understanding both users and accounts.

*Is the aim to find where the product has an opening?* The listing calls this discovering product opportunities.

A yes to any of the six questions means the task falls inside what the Amplitude plugin is described as doing. A single project can touch several areas. A product manager who wants to read an existing chart, build a dashboard and then look after an experiment has three tasks, and each one corresponds to an item in the plugin's description: "analyze charts", "create dashboards" and "manage experiments".